**MCP tunnels with Docker Compose: status and footprint**

MCP tunnels deployed with Docker Compose run the tunnel stack as hardened containers on a single host that has both Docker and Docker Compose installed. For availability, an operator can replicate the identical configuration across multiple hosts. On Claude Platform the feature is in research preview, and trying it requires requesting access at https://claude.com/form/mcp-tunnels. Claude Enterprise has its own separate guidance for MCP tunnels.